**Which MCP auth extensions are available?**

There are two official Model Context Protocol (MCP) authorization extensions in the modelcontextprotocol/ext-auth repository:

- **OAuth Client Credentials**, for machine-to-machine authentication through the OAuth 2.0 client credentials flow, with no user interaction.
- **Enterprise-Managed Authorization**, for centralized access control in which employees reach MCP servers through their organization's identity provider (IdP).

Both add capabilities beyond the OAuth 2.0 framework in the core MCP specification. Neither one is active by default, and each works only when the MCP client explicitly supports it.